**Is switching to Bedrock a one-line edit?**

*We call `claude-opus-5-5` through `new Client()` in PHP. Management wants the traffic on AWS, and I told them I'd only swap the constructor. Did I miss anything?*

You missed the model ID. Moving to the Messages-API endpoint on Amazon Bedrock with Anthropic's PHP SDK changes the client and the model string:

```php
use Anthropic\Bedrock\MantleClient;

$client = new MantleClient(awsRegion: 'us-east-1');

$message = $client->messages->create(
    model: 'anthropic.claude-opus-5-5',
    maxTokens: 16000,
    messages: [
        ['role' => 'user', 'content' => 'What is the capital of France?'],
    ],
);
```

Bedrock model IDs carry an `anthropic.` prefix, so every request that names Claude Opus 5.5 needs the edit. `MantleClient` also reads AWS credentials from the environment, which requires `composer require aws/aws-sdk-php`.